Bito's AI Code Review Agent was the company's first innovation. CEO Amar Goel said the agent "completes a detailed code review like a human." More advanced tools came after it, among them Bito Wingman, which Goel characterized as "a coding agent that understands complex commands and acts on your behalf."